Guests at a ski resort ask a concierge bot about lift status, and the bot answers by calling a tool. Its code shortens long chats by summarizing all but the last five messages. Now and then the summarizing call is refused, always when the split lands just after the bot asked for lift data.

The Claude API rejects a compaction request if its messages finish with an `assistant` turn whose tool call has no result yet. A fixed message count can produce exactly that ending, with the call among the older messages and its result among the kept ones.

Keep-tail compaction (beta header `compact-2026-09-04`, on models such as `claude-sonnet-5-6`) leaves the cut point to the developer. The bot should move the cut until no tool call is open, so that each call and its result are either both summarized or both kept.